Two exchange-rate lookups arrive in a single Claude response inside a budgeting app. The euro lookup works and the yen lookup times out. The app catches the exception, drops the failed call, and answers only the first.

The Claude API expects every call to be answered. The `user` message that follows must hold one `tool_result` block for each `tool_use` block in the assistant's content, and a tool that failed still counts. The failure is reported with `is_error` set to `true` and the error message in `content`:

```json
{
  "role": "user",
  "content": [
    { "type": "tool_result", "tool_use_id": "toolu_01", "content": "0.92" },
    {
      "type": "tool_result",
      "tool_use_id": "toolu_02",
      "content": "ConnectionError: rate service timed out",
      "is_error": true
    }
  ]
}
```

Claude might then issue a new `tool_use` block for the same tool, so the app should cap how many retries its loop allows.